**Matching eval config to production config**

"Eval config matches production config" is a health check for evals of Claude API applications. It consists of diffing five things in the eval against what actually ships: the system prompt, tool definitions, model version, sampling parameters and scaffolding. The check also covers how the model is called. The eval runner must invoke the application's real entry point, because a re-implemented call silently measures a different setup from the one users get.